Adding `expiresInSeconds` to `$client->files->upload()` in the Anthropic PHP SDK (0.43.0 or later, no beta header) gives a Claude Files API file an expiry. The clock starts at the upload. The argument takes whole seconds, with 3,600 (1 hour) as the lowest value and 7,776,000 (90 days) as the highest. After the upload the expiry is fixed, and it is not a control that guarantees deletion.

```php
use Anthropic\Core\FileParam;

$temporary = $client->files->upload(
    file: FileParam::fromString($content, 'report.txt', contentType: 'text/plain'),
    expiresInSeconds: 3600,
);
```